**Q: I administer a third-party (3P) deployment of Claude Desktop with the built-in browser on. Can `builtinBrowserBlockedDomains` stop websites from reaching local apps and network devices?**

Only partly. `builtinBrowserBlockedDomains` can block devices on the network, but it cannot block local apps on the computer.

The related control arrived in Claude Desktop v4.4212.0 (2026-10-29), which added a per-site "Local network access" setting to the built-in browser (`builtinBrowserEnabled`) in 3P deployments. When an https site first tries to reach an app on the computer or a device on the network, the user is asked whether to allow it. For local apps, plan around that per-site question, because the blocked domains list doesn't cover them.